Samir is reviewing a pull request from Claude that changes the incident-response instructions. The request came out of a thread in the payments channel, and he assumes the edit will only affect that team.

It will travel further. Skills in a Claude Tag skills repository reach every channel under the scope they are attached to. A skill is a set of instructions for a tool or process, and the repository is the git home for those skills. Once Samir merges, the push to the default branch syncs the updated plugin to the organization automatically, and the next thread in any covered channel uses the updated skill.

He should therefore check that the change suits all of those channels. If it only records a one-off decision or a format preference of the payments team, it belongs in that channel's memory instead.